**`claude_survey_response_submitted`**

`claude_survey_response_submitted` is an activity type in the Compliance API feed (`GET /v1/compliance/activities`). It records that a member submitted their response to an in-app survey run by their organization. Two limits apply when reading it. The record omits the response content, so the member's answers are not in it. A retried submission can also produce more than one record for the same response.